**I insert a developer message halfway through my chat history to change the rules. Does it stay in that position when the OpenAI SDK calls Claude?**

Its position is lost. Claude's OpenAI SDK compatibility layer hoists system and developer messages, meaning it lifts them out of the conversation wherever they occur. It joins them with a single newline (`\n`) between each and supplies the combined string as the top-level `system` field, ahead of all other messages. Your halfway instruction ends up at the start along with the rest. To introduce system instructions at a later point in a conversation, use mid-conversation system messages in the native Claude API.